API credits included with a Claude Max, Ultra, or Team plan are spent before any credits that the linked Claude Console organization has purchased. Auto-reload, the setting that adds credits to the purchased balance, looks only at that purchased balance. It reloads when the purchased balance reaches the organization's threshold, even if included credits remain.